`/reload-plugins` is the Claude Code command to run in an already open session after you install a plugin from your shell with `claude plugin install`. It loads the newly installed plugin into that session. The other way to load a plugin installed from the shell is to start a new Claude Code session.

```text
/reload-plugins
```